`networking` on a Claude Managed Agents environment (the reusable sandbox config) affects the agent's web tools in just one case. When it is `limited`, `web_search` and `web_fetch` reach only the hosts named in `allowed_hosts`, and if that list names no hosts they return no page or search result. Any other `networking` choice places no restriction on the two tools. An enabled web tool therefore cannot be assumed to be confined by the environment unless the value is `limited`.